# Worked Example: Creating Breakout Rooms With the Zoom Windows Meeting SDK

Suppose a host's Windows app needs first one breakout room and later three more. The steps below follow the singleton-hierarchy guide in the Zoom plugin from Anthropic's knowledge-work-plugins repository. Here `meetingService` is the app's `IMeetingService` pointer.

**Before starting.** Controllers come back as `nullptr` when the client is not in a meeting. The app therefore calls `meetingService->Join(joinParam)` and waits for the `MEETING_STATUS_INMEETING` callback before it fetches anything.

**One room (Level 3).** The app goes from the meeting service to the breakout controller and then to the creator helper. Only a host receives a valid `IBOCreator`, so the pointer is checked before use.

```cpp
IMeetingBOController* boCtrl = meetingService->GetMeetingBOController();
IBOCreator* creator = boCtrl->GetBOCreatorHelper();
if (creator) {
    creator->CreateBreakoutRoom(L"Room 1");
    creator->AssignUserToBO(strUserID, strBOID);
}
```

`CreateBreakoutRoom` takes the room name, and `AssignUserToBO` places the user given by `strUserID` in the room given by `strBOID`.

**Three rooms together (Level 4).** One more step down yields `IBatchCreateBOHelper`, which uses a transaction: begin, list the rooms, commit.

```cpp
IBatchCreateBOHelper* batch = creator->GetBatchCreateBOHelper();
batch->CreateBOTransactionBegin();
batch->AddNewBoToList(L"Room 2");
batch->AddNewBoToList(L"Room 3");
batch->AddNewBoToList(L"Room 4");
batch->CreateBoTransactionCommit();
```

The commit creates all three rooms at once. The capitalization differs between the two transaction methods: the opening call is spelled `CreateBOTransactionBegin()` with "BO", while the closing call is `CreateBoTransactionCommit()` with "Bo". Since `batch` is obtained from `creator`, this second block also depends on the app having a valid creator, which means running as host.